A data engineer named Lena notices that her Slack channel can reach the analytics service two ways. The workspace has a bundle with one credential for it, and her team's channel has its own bundle with another. She asks which login Claude will pick when someone requests a report there.

In Claude Tag, bundles of access apply at three scopes: **Slack** (every connected workspace and channel), a workspace, and a single channel. A channel inherits from the levels above it, so overlaps like Lena's happen. When several credentials cover the same request, Claude takes the one from the narrowest scope.

For a request in her team's channel, the channel bundle's credential wins over the workspace's. In a neighboring channel without its own bundle, a workspace credential would be used ahead of one set on **Slack**.